Cloud provider IAM, short for identity and access management, decides who can call the API in a workspace on two platforms: Claude Platform on AWS and Claude Models on Google Cloud (Anthropic managed). On both, workspace members aren't assigned, and neither are workspace roles such as Workspace Developer or Workspace Admin. That remains true when you work in the Claude Console.